# Product spec review: mid-chat toggles in an assistant built on the Claude API

A chat product plans to add controls that users can flip during a conversation. The backend uses prompt caching, whose prefix runs `tools` → `system` → `messages`, and a model with preserved thinking, with earlier thinking blocks sent back in later requests. Each control was checked for two separate risks: losing cached content, and invalidating thinking blocks.

**"Search the web" switch.** Toggling web search invalidates the system and messages caches. A second risk is more serious. Adding the web search tool is an edit to the tools, and on models with preserved thinking such an edit invalidates the thinking blocks that come after it. A request that returns those blocks can fail with a 400 error. The switch should therefore change tools by appending a message.

**"Show citations" switch.** Turning citations on or off carries the same cache cost as web search: the system and messages caches are invalidated.

**"Effort" slider.** Moving `output_config.effort` can invalidate the messages cache, and on some models the tool and system caches too. Thinking blocks stay valid. Sending the default value explicitly counts the same as leaving it out.

**"Thinking" settings.** Different thinking parameters always invalidate the messages cache. The tool and system caches also go on models that render the thinking configuration ahead of them.

**"Edit persona" box.** Rewriting the system prompt, like editing an earlier message, invalidates later thinking blocks and can produce the 400 error. New instructions belong in an appended message.

**"Tool preference" menu.** This maps to `tool_choice` (`toolChoice` in Java and PHP, `ToolChoice` in C# and Go). As with effort, changing it leaves thinking blocks valid even when the cache is invalidated.